**New to this, sorry if it's basic. A friend who ran the Linear × Claude Managed Agents example a while ago told me to put my settings in `.env.local`. Does that hold for the copy in claude-quickstarts?**

That advice fits the older version only. When the Linear × Claude Managed Agents example lived in anthropics/claude-cookbooks, it read its configuration from `.env.local`. The version in anthropics/claude-quickstarts reads its configuration from `.env`, so that is the file your settings go in. Someone who is carrying an existing setup over from the cookbook code needs those values in `.env` as well. The configuration file is one of four things that changed when the example moved between repositories.